Pruning stale code and systems is a task where AI can help directly, according to Anthropic's "Preparing your security program for AI-accelerated offense." Identifying unused code is tedious, and the guidance says AI models are good at tedious tasks. Given read access to a codebase and traffic logs, a model can list the endpoints that have no callers and have not received traffic. It can then explain what removing each one would affect.